**Q: Do we have to build our own images for the software that runs a Claude Enterprise MCP tunnel?**

You don't. The tunnel stack that links a private Model Context Protocol (MCP) server to claude.ai consists of a few containers, and they come from images that Anthropic publishes. A typical deployment has three parts: `tunnel-client`, `mcp-proxy` and `setup`. Each time you deploy the stack in a cluster or on a host, the result is called an install.

Choose the method by where the stack will run. On Kubernetes, set it up with Helm; on a Linux host, use Docker Compose. Both setup guides finish with a tested connector. Tunnels need the Claude Enterprise plan and access granted by Anthropic.